**Which admin tool to use with Managed Agents 0.20.0**

Admin scripts kept from an older install can break once self-hosted Claude Managed Agents is on 0.20.0. The known failure is the `find-message` command of the previous admin CLI, which stopped working. You already have the replacement, because it comes in the archive you extracted for the new release. Point your scripts at that archive's `cma-server-admin`.